Dmitri's hook script answers every auto mode refusal in Claude Code with permission to try again. It usually works, but on a few refusals nothing extra shows up in the conversation, and he has started hunting for a bug in his JSON.

The script returns `hookSpecificOutput.retry` set to `true` from a `PermissionDenied` hook, and it may be perfectly correct. Claude Code disregards `retry: true` when the auto mode classifier produced no verdict on the action. Two situations cause that: the classifier's response didn't parse, or a safety check separate from auto mode refused the classifier's own request. In those cases the rejection message from Claude Code already tells the model whether to retry later or move on.

Dmitri can recognize such denials in the hook's input, where `reason` starts with `Auto mode could not evaluate this action and is blocking it for safety`.